# Decision Guide: Which Zoom Whiteboard MCP Tool Writes Your Whiteboard?

Zoom Whiteboard MCP is an MCP (Model Context Protocol) server for Zoom whiteboards. The Zoom plugin, a partner-built Claude plugin in Anthropic's knowledge-work-plugins repository, describes the purpose of each of its tools. For the tools that create or change a whiteboard, the choice depends on the input you have.

**Does the whiteboard already exist?** If you want to change its metadata, use `update_a_whiteboard_metadata`, which updates whiteboard metadata. If you need a new board, continue.

**Is your material brainstorm input?** Problems, ideas and next steps are the kind of input that `create_a_whiteboard_for_brainstorming` turns into a whiteboard.

**Is it written like a meeting summary?** Choose `create_a_whiteboard_for_meeting_summary`, which generates a whiteboard from meeting-summary style input.

**Is it strategy-analysis content?** The matching tool is `create_a_whiteboard_for_strategy_analysis`, which generates a whiteboard for that kind of content.

**Do you have scripted content or structured input?** In that case `create_a_whiteboard_by_script` fits, since it creates a whiteboard using either.

**Does none of these apply?** The plain `create_a_whiteboard` tool creates a whiteboard, and the plugin's catalog names no particular kind of input for it.

One warning applies at every branch. The Zoom plugin's guide says to validate the request schema before using any of these tools, whether it is the metadata update, the brainstorming, meeting-summary or strategy-analysis generator, the scripted creator or the plain creator. The request schema is the definition of the inputs a tool accepts, so picking the tool by purpose is the first step and checking its schema is the second.